**Q: Can we run our own check before Claude Code executes a shell command, and stop the command if the check objects?**

Yes, with a hook, which is a command Claude Code runs at a set point. A `PreToolUse` hook whose matcher is `Bash` runs before every Bash tool call, and the script it runs can block the call. In the team's committed `.claude/settings.json`:

```json
{
  "hooks": {
    "PreToolUse": [
      {
        "matcher": "Bash",
        "hooks": [
          {
            "type": "command",
            "command": "\"${CLAUDE_PROJECT_DIR}\"/.claude/hooks/block-rm.sh"
          }
        ]
      }
    ]
  }
}
```

The settings file only points to the script. The script is a separate file in the repository, here `.claude/hooks/block-rm.sh`, which your team writes.